**Theme matching for MCP Apps in Claude: the two steps**

Theme matching makes an MCP App blend into Claude's conversation in light and dark mode. It assumes the app already has a registered UI resource and an `App` instance from `@modelcontextprotocol/ext-apps`. The first step lets the host background show through: leave the body background unpainted, declare `color-scheme`, and request a borderless frame. The second step applies the host style variables, which are CSS custom properties supplied by Claude, at runtime.